`cma-server-db` is the Kubernetes Secret that holds the PostgreSQL password for self-hosted Claude Managed Agents, under the key `PGPASSWORD`. The password is generated with `openssl rand -hex 32` into `secrets.env`, and this Secret keeps it after that file is deleted. It belongs to the login role `cma_server`, which owns a database of the same name. An administrator creates both, putting the password in place of `...`:

```sql
CREATE ROLE cma_server LOGIN PASSWORD '...';
GRANT cma_server TO CURRENT_USER;
CREATE DATABASE cma_server OWNER cma_server;
```